**Q: I plan to allowlist MCP servers by the name they report during discovery. Sound reasonable?**

No, that name is not a safe basis for an allowlist. In the Model Context Protocol (MCP) specification version 2026-07-28, the `DiscoverResult` returned by `server/discover` holds the server software's name and version in `_meta['io.modelcontextprotocol/serverInfo']`:

```json
{
  "_meta": {
    "io.modelcontextprotocol/serverInfo": {
      "name": "ExampleServer",
      "version": "1.0.0"
    }
  }
}
```

The server reports this value about itself, and the protocol does not verify it. Its intended uses are display, logging and debugging. Clients **SHOULD NOT** rely on it for security decisions and **SHOULD NOT** change their behavior based on it. Servers **SHOULD** include the field.